The investment committee meets tomorrow morning, and Ravi has finished analyzing Microsoft with Claude. His findings are spread across a long conversation, while the committee expects a brief Word file.

This is the Create phase of Claude's investment memo workflow. Ravi specifies the length, the contents and the format:

```
Create a 2-page investment memo for Microsoft including: executive summary with investment recommendation, business overview with segment analysis, financial performance highlighting the trends we identified, valuation using fair value compared to current price, and key risks. Format as a Word document.
```

The resulting memo synthesizes all the previous analysis into a structured document, so the request comes after the data has been retrieved and analyzed. The memo suits initial screening or committee review.